**Surely admin calls are exempt from Claude's IP allowlist? My runner's IPv4 range is listed, but it sometimes connects over IPv6, and I figured that wouldn't matter for an admin credential.**

It does matter. While the allowlist is on, requests to the Admin API's IP allowlist endpoints (in beta) have to come from an address on the list, so run your job from a listed network.

An IPv4 entry also doesn't cover the same machine's IPv6 address, because each address family needs a range of its own. A runner that may use either one needs both kinds of entry, for example:

```json
["198.51.100.0/24", "2001:db8::/48"]
```

Add the missing IPv6 range by sending the update from an address that is already listed.